**`/model` as the check for a `modelPicker` change**

The `/model` command, run in a new Claude Code session, confirms that a `modelPicker` managed setting with `replaceBuiltInOptions` set to `true` has taken effect. The picker should then display the **Default** row, rows taken from the `options` list such as **opus**, and any other model the session is using. A model absent from `options` can therefore still appear when the session happens to be running on it.